Suppose a company's product runs on the Claude API or on Claude Models on Google Cloud (Anthropic managed), and an eligible customer wants a model from the Fable family under Enterprise Frontier Safeguards (EFS), which places safety data in a bucket held by the company or that customer. Three versions qualify on either platform in the Messages API beta of EFS for customer traffic: Claude Fable 5, Claude Fable 5.1 and Claude Fable 5.2.